After an HR coordinator uploaded a new build of an onboarding plugin, colleagues reported garbled checklists in Claude. The owner rolled everyone back, the coordinator uploaded a fix, and yet members still have the older build.

In a manual organization marketplace on a Claude Team or Enterprise plan, the plugin's version history decides which version members get. "Revert to this version" moves members to an earlier one, and "Make this the current version" selects another. After a revert, members stay on the earlier version until another one is made current, even when a new version has been uploaded. The owner needs to open the version history and select "Make this the current version" on the fix.

Neither action deletes anything, and a single version can't be deleted, so the garbled build remains in the history.